**Finding papers, preprints and publications**

A researcher looking for bioRxiv or medRxiv preprints reaches them through a deepsense.ai MCP server. Biomedical literature and research articles are searched through the U.S. National Library of Medicine, and Consensus handles AI-powered search and synthesis of peer-reviewed research. All three fall under the category placeholder `~~literature`. For academic research and publications, John Wiley & Sons is the provider, tagged `~~journal access`. These servers all belong to Anthropic's Bio-Research plugin.